**Workspace removal vs. org removal: same effect on a personal key?**

*A developer is moving off our project. Deciding whether to pull him from one Claude Platform workspace or from the whole organization. Does it matter for his personal API key?*

It matters a lot. A personal key belongs to a user, and the two removals treat it differently:

- **Removed from a workspace:** his key stops working in that workspace shortly after the removal.
- **Removed from the organization:** his personal keys are archived.

Archiving doesn't get undone by inviting him back. A re-invited user has to create new keys, because archived ones are not restored. If he's staying with the organization and only leaving this project, removing him from the workspace cuts off his key there without archiving it.